# Migration note: taking refusal retries to AWS

A team whose custom retry code redeems fallback credit has three AWS destinations to compare. Fallback credit is the token that a refusal returns so that a retry on another model is billed as if the conversation had started there.

**What stays the same.** On all three, the feature is a beta of the Messages API. Your code still sends the `fallback-credit-2026-07-01` header on both requests and places the refusal's `fallback_credit_token` on the retry. That handling is needed only for retries you write yourself. Managed Agents has no fallback credit, and batch processing neither hands out tokens nor accepts them.

**Claude Platform on AWS.** The beta covers Claude Fable 5.2, Claude Fable 5.1, Claude Fable 5, Claude Opus 5.6, Claude Opus 5.5, Claude Opus 5, Claude Sonnet 5.6 and Claude Sonnet 5.5. A workload on a Claude Mythos model won't find it listed here.

**Amazon Bedrock.** Coverage is Claude Fable 5.1, Claude Mythos 5.1, Claude Fable 5, Claude Opus 5.5, Claude Opus 5 and Claude Sonnet 5.5. Among the AWS options, this is the one that lists Claude Mythos 5.1.

**Amazon Bedrock (bedrock-runtime).** Three models are covered: Claude Fable 5.2, Claude Opus 5.6 and Claude Sonnet 5.6.

**Token binding.** Neither Bedrock option has workspaces, so the token is tied to your caller identity. If a separate worker performs retries, have it call under the identity that received the refusal. Claude Models on Google Cloud (Google managed) binds tokens the same way.